`<public_url>/oauth/callback` is the address an operator registers on the Okta OIDC web app after deploying the Claude apps gateway with the AWS Terraform module in anthropics/claude-code (`examples/gateway/aws/terraform`). Here `<public_url>` stands for the value of `public_url` in `gateway.yaml`. The same post-deploy step includes confirming that this `public_url` matches the host that was aliased to the load balancer (ALB).